# Questions and answers on the mechanics of `/pre-meeting`

These answers describe what the `/pre-meeting` skill, part of Anthropic's Claude for Financial Advisors plugin, instructs Claude to do when it gathers data for a client review document.

**Does "No installed connectors found" mean nothing is connected?**
No. The skill says `ListConnectors` can give that answer while several connectors are live and working, and in some clients it shows the user a card without returning data. An empty result is treated as unknown. The tool can explain a gap, but it never establishes one.

**Which field matters when `ListConnectors` does list entries?**
`enabledInChat` matters, and `connected` does not decide. An entry with `connected: true` and `enabledInChat: false` is authenticated but turned off for the current chat, so the advisor is told it can be enabled there. A `connected` value that is absent or `null` signals unknown status rather than disconnection.

**How are the reads launched?**
Through the Agent tool, with one subagent call per data source, all placed in the same message so they run concurrently:

```
Agent(claude-for-financial-advisors:source-extract)
```

Each runs in the foreground with `run_in_background: false`, which brings every block back within the turn.

**Can Claude skip subagents when only one or two systems are connected?**
No. Each data source still gets its dispatched read. The timing exception is a source whose systems overlap: its read goes out once the advisor says which system is the book of record, meaning the one to rely on.

**Why use subagents instead of direct tool calls?**
The skill offers two reasons. Bulky raw material (email threads, full holdings tables, an estate look-back) never enters the main context, leaving one compact block per source to assemble from. And all extraction proceeds simultaneously rather than in sequence.